**A client constructed without credentials**

Python SDK code for Linked billing, a Claude API beta, builds its client with no arguments:

```python
client = anthropic.Anthropic()
```

The credentials come from environment variables holding the federation settings of the operator service account, the developer's own account that sends customer-billed requests. The CLI reads the same settings. If `ANTHROPIC_API_KEY` or `ANTHROPIC_AUTH_TOKEN` is set in that environment, it wins over federation, so both must be unset. Among the federation settings, the variable that locates the federation JWT's file is `ANTHROPIC_IDENTITY_TOKEN_FILE`.